**What to include when reporting a failed Managed Agents request**

For Anthropic to follow a failed request from one end to the other, the report needs the identifier of that request. Error bodies from the Claude Managed Agents beta endpoints supply one, in a form like `req_011CRv1W3XQ8XpFikNYG7RnE`. It sits at the top level of the JSON and is separate from the nested `error` object that holds the error's `type` and `message`. Copy the value of that field, `request_id`, into the report.